**Does deleting the storage destination erase what's in my S3 bucket?**

*I deleted our EFS storage destination, so the transcripts are gone and the bucket is clean for reuse, right?*

No. On Claude Platform, deleting a storage destination for Enterprise Frontier Safeguards (EFS, in beta) removes nothing from the Amazon S3 bucket. The destination is only Anthropic's record of the bucket. Transcripts, Safety Cases and your team's responses can all still be stored there, and anyone who has access to both the bucket and its key can read them.

Before anyone uses that bucket for customer-owned storage again, empty it. The bucket keeps versions, so emptying it includes the earlier versions of each file as well as the current ones.